Group mappings in Claude or Claude Console need groups prepared in the Identity Provider (IdP). An admin creates one group for each role to assign and, except on the single-seat Enterprise plan, groups for each seat type as well. At least one user, including the admin doing the setup, must be in a group that will be mapped to Owner (Claude) or Admin (Console). There are no naming requirements, but including something like `anthropic-claude-` or `anthropic-console-` in the name is recommended for easier identification.